**Claude gift subscriptions cannot be stacked**

Claude gift subscriptions come with a redemption limit for recipients: several gifts cannot be redeemed at the same time, and redemptions cannot be stacked. A person who has been given two or more Claude gifts is not able to apply them together. Previously purchased gifts also expire 365 days after purchase, which is worth keeping in mind when holding more than one.